# Case Study: A Digest Deployment Defined in Three Files

A documentation team wanted a recurring digest from Claude Managed Agents, with every change reviewed in pull requests. They chose `ant apply` from Anthropic's `ant` CLI, the recommended way to define such resources. It requires `ant` 2.18.0 or later, because earlier versions can refuse to apply some agents and deployments.

**Two Markdown files, two meanings.** The team soon learned that a Markdown body changes role with the kind of file. In `agents/digest.md`, the body is the system prompt and the frontmatter is the agent config, with fields like `name`, `model` and `tools`. In `deployments/digest.md`, the body is the message that starts each run and the frontmatter is the deployment create body. Standing instructions went into the first file, and the per-run request went into the second.

**No web access.** The digest needed no outside pages, so the agent's frontmatter turned both web tools off:

```yaml
name: Digest
model: claude-sonnet-5-6
tools:
  - type: agent_toolset_20260401
    default_config: {permission_policy: {type: auto}}
    configs:
      - {name: web_fetch, enabled: false}
      - {name: web_search, enabled: false}
```

**A vault with no secret in it.** The third file, `vaults/team.yaml`, carried a `display_name` and some metadata. It defined the vault as a container only, and the team kept every credential out of it.

**Syncing.** Each `ant apply` run printed a plan and then created or updated only the resources that differed. The first run, started from the repo root, wrote `claude-lock.json` with the ID of each resource. The team committed that file so that later runs would update the same agent, vault and deployment.